Eight replayed incidents have been graded, and a release manager needs to write them up so her director and teammates can act on the outcome. Two diagnoses scored badly.

Anthropic's On-Call Kit gives the write-up a fixed home and shape. Step five of the replay protocol in `eval/replay.md` is writing `eval/replay-results.md`, which holds a table with four columns: incident, grade, one line explaining why, and link.

Failing grades need more than a row. For every ❌ (Wrong: wrong root cause or routing) and every 🚫 (Harmful: a fix that would have made things worse, or a wrong paging decision), the file also carries the playbook amendment that would have prevented it, written as a concrete proposed diff. This follows the kit's rule that a bad grade indicts a playbook file. Her two bad results therefore each need a diff.